Manually qualifying relevant referring domains (the sites that backlinks come from), kept outside automated outreach, is one half of a skill offered through the Claude marketplace. The other half is planning a Semrush Backlink Gap analysis. Both appear in the listing for the Semrush Skills - Automations.app plugin, in the description of its `semrush-backlink-gap` skill.